Upgrading the model behind a veterinary clinic's appointment-reminder writer sounds like a one-line edit, but the prompts were shaped around the old model, and the developer plans to rewrite them by feel until the messages look right.

The `/claude-api hillclimb` flow suits this job better. Hill-climbing means running a fixed eval (a scored set of test prompts), reading the failures, changing something in the codebase and running again until the score stops moving or the budget runs out. When the reason for the climb is a move to a newer Claude model, the flow adds one condition: the model migration guidance is read alongside it, and each proposed change accounts for the new model's breaking changes and behavioral shifts. So the developer learns how the target model differs first, then picks each round's prompt edit with those differences in view.